A robotics club's test-running agent hands Claude whatever text a command printed. A failed test, a silent `mkdir` and a hung simulator can all come back looking alike, sometimes as an empty string.

Anthropic's orchestration mode example for the Claude API makes each outcome explicit. Its Python `run_bash` function, which executes commands for the `bash_20250124` tool, returns a tuple `(output, is_error)`:

| Outcome | Output text | `is_error` |
|---|---|---|
| Timeout | "command timed out after 60s" | True |
| Nonzero exit | prefixed with "(exit code N)" | True |
| Nothing printed | "(no output)" | depends on exit code |
| Over 8000 characters | cut, then "(truncated at 8000 chars)" | depends on exit code |

The function ends like this, where `proc` comes from `subprocess.run`:

```python
if proc.returncode != 0:
    output = f"(exit code {proc.returncode})\n{output}"
return output, proc.returncode != 0
```

It is example code and provides no sandbox.